**Screen readers and Claude Code in VS Code**

*I use a screen reader. Will it tell me when Claude answers or needs my approval in the VS Code version of Claude Code, or do I have to keep checking?*

It can announce those events for you. Claude Code 2.1.236, which shipped on August 19, 2026, added screen reader support for the transcript in VS Code. Live announcements cover four kinds of events: Claude's replies, permission requests, errors, and changes in status. That release also brought per-turn heading navigation, so each turn of the conversation can be reached by moving between headings. Running `claude --version` shows which version of Claude Code you have installed.